**Q: Can't my MCP app widget just load the ext-apps library from a CDN with a script import? Pasting a whole bundle into the HTML looks clumsy.**

No, a CDN import won't load. According to the widget-templates reference of the `build-mcp-app` skill (in the `mcp-server-dev` plugin, repository anthropics/claude-plugins-official), the widget runs in an iframe whose CSP, its Content Security Policy, blocks CDN script imports. For that reason every template in the reference inlines the `App` class from `@modelcontextprotocol/ext-apps` at build time. The library's code becomes part of the widget's own HTML, and the widget script reads the class from a global:

```js
const { App } = globalThis.ExtApps;
```